**List Memory Stores (Amazon Bedrock)**

List Memory Stores (Amazon Bedrock) is a beta endpoint of the Claude API, reached with this method and path:

```
GET /anthropic/v1/memory_stores
```

A call returns one page of memory stores, not the whole collection at once. The stores on that page are sorted newest first, so the most recent store appears at the top of the `data` array. When more stores remain, the response supplies a `next_page` cursor for fetching them.